No hint about the cause comes back to a GitHub Actions job whose Workload Identity Federation (WIF) exchange for Claude API access is refused. Whichever check failed, the answer is identical: status `401`, error type `authentication_error`, message `Authentication failed`. Reading the CI log more closely will not reveal more, so look up the attempt in the Claude Console instead. Most denied attempts have their reason recorded on the authentication history page at `https://platform.claude.com/keys/workload-identity?tab=history`.